One `tool_result` block per batch of output is the guideline for progress updates, the later results with `status: "running"` that async tools on the Claude Messages API use to show Claude partial output. The reason is cost: each update takes a request and a response from Claude. An application therefore gathers whatever its slow tool emits between requests and sends it together. When several late text outputs of one call are joined, a line break goes between them.